A solutions architect is puzzled. An agent demo works when pointed at its own repository, but when he points it at a nearly empty repository created for the new app, it quits without writing code. He wants to know what differs between the two setups.

The difference is where the prompts live, according to LEARNINGS.md in the archived anthropics/riv2025-long-horizon-coding-agent-demo repository. The original harness repo has `prompts/` committed, so cloning it gives the agent subprocess everything it needs. A separate target repo is the intended deployment pattern, and such a repo is typically thin, containing only `.github/` workflows. In that arrangement the prompts are baked into the Docker image at `/app/prompts/`, while the subprocess's working directory points at the cloned repo, which has none. `claude_code.py` falls back to the working directory when `PROJECT_ROOT` is unset, so it missed them.